**Choosing an endpoint for Plugin installation settings in the Claude API**

In the Claude API, an organization-owned Plugin's installation settings determine which members it is for. The right endpoint depends on what needs to happen to those settings.

*To see which settings a Plugin has,* call List Plugin Installation Settings. It uses `GET`, its path ends at `installation_settings`, and the newest-created settings come first in the list.

```
GET /v1/organizations/plugins/{plugin_id}/installation_settings
```

*To put a setting in place or alter one,* call Set Plugin Installation Setting. It uses `POST`, and it applies either to the whole organization or to one RBAC Group.

```
POST /v1/organizations/plugins/{plugin_id}/installation_settings/{target}
```

*To take a setting away,* call Remove Plugin Installation Setting. It uses `DELETE` and removes the organization-owned Plugin's own installation setting, again for the whole organization or for one RBAC Group.

```
DELETE /v1/organizations/plugins/{plugin_id}/installation_settings/{target}
```

The set and remove endpoints share an identical path, ending in `{target}`, so the HTTP method is what tells them apart: `POST` sets or changes, and `DELETE` removes. The list endpoint is the only one of the three whose path has no `{target}` segment. Every one of these calls concerns a Plugin that the organization owns and carries `{plugin_id}` in its path.